A newsroom drafting tool records the model name and speed setting from the first event of each stream. An editor notices that some drafts were finished by another model, while the log still credits the requested one.

The tool uses server-side fallback, a Claude API beta (header `server-side-fallback-2026-07-01`) that continues a refused request on a different model. After a refusal partway through a stream, the opening `message_start` event still names the requested model. The answering model can be read in two places: `to.model` on the last `fallback` block (the handover marker in `content`), or the `fallback_message` entry in the final `message_delta`.

Three usage fields need separate care. `usage.service_tier`, `usage.inference_geo` and `usage.speed` are taken from `message_start`, so they describe the attempt that opened the stream. The log should attribute them to that attempt.